The `content` array of one `user` message can carry both the answer to a `wait` call and the final result of the slow call, when an application uses async tools on the Messages API:

```json
{ "role": "user", "content": [
  { "type": "tool_result", "tool_use_id": "toolu_02", "content": "A result arrived." },
  { "type": "tool_result", "tool_use_id": "toolu_01", "content": "227 passed, 1 failed: test_login" }
] }
```

Here `toolu_02` is the `wait` call and `toolu_01` is the `run_tests` call that was earlier answered with `status: "running"`. The feature is supported on Claude Opus 4.8 and newer models.